**Finding out why a notification was skipped (TypeScript Agent SDK)**

If delivery of an agent's notification is skipped in the Claude TypeScript Agent SDK, the tool result can give the reason as `"config_off"`, `"user_present"` or `"no_transport"` in the optional field `disabledReason`. Whether a push or local notification went out is shown by `pushSent` and `localSent`, which are optional, like the `sentAt` string. A `message` string is always included. The type is `PushNotificationOutput`, and the tool is `PushNotification`.

```typescript
function logSkip(output: {
  message: string;
  disabledReason?: "config_off" | "user_present" | "no_transport";
}) {
  if (output.disabledReason) console.log(output.disabledReason, output.message);
}
```